`context_management={"edits": [...]}` is the Anthropic Python SDK argument that configures context editing, a beta Claude API feature that clears old content before the prompt reaches Claude. The call below combines both strategies, with `clear_thinking_20251015` in the required first position. Thinking is kept for 2 turns, and tool result clearing starts above 50,000 input tokens and keeps 5 tool uses.

```python
client = anthropic.Anthropic()

response = client.beta.messages.create(
    model="claude-opus-5-6",
    max_tokens=16000,
    messages=[{"role": "user", "content": "Search for recent work on solid-state batteries."}],
    tools=[{"type": "web_search_20250305", "name": "web_search", "max_uses": 5}],
    betas=["context-management-2025-06-27"],
    context_management={
        "edits": [
            {
                "type": "clear_thinking_20251015",
                "keep": {"type": "thinking_turns", "value": 2},
            },
            {
                "type": "clear_tool_uses_20250919",
                "trigger": {"type": "input_tokens", "value": 50000},
                "keep": {"type": "tool_uses", "value": 5},
            },
        ]
    },
)
```